**`child_page` and `child_database` blocks in Notion**

The `child_page` and `child_database` blocks in the Notion API are read-only markers, and each has the payload `{title}`. The things they stand for are created through their own endpoints:

```
child_page      POST /pages       (with a page_id parent)
child_database  POST /databases
```

A child page needs a `page_id` parent in its `POST /pages` request. This behavior is described in the notion-api skill of Anthropic's claude-tag-plugins repository.